`organization_mcp_servers_disabled` is a Claude API beta error code with HTTP status 403. It means an admin of the organization has turned off MCP servers in the Console, so the request cannot use the `mcp_servers` field. The details arrive as a `BetaOrganizationMCPServersDisabledErrorDetails` object, which has one listed field:

```json
{"error_code": "organization_mcp_servers_disabled"}
```